**I want my admin page to show "days left" for each sandbox. Which response field do I read?**

No field in the `container` object gives you that number. In programmatic tool calling on the Claude API (Claude running code that calls your tools, with `code_execution_20260120` or later), responses include a `container` field holding two values, the container's `id` and an `expires_at` timestamp:

```json
{ "id": "container_xyz789", "expires_at": "2026-01-20T14:30:00Z" }
```

The name is tempting, but `expires_at` is a shorter rolling value and doesn't report the 30-day limit. Containers expire 30 days after creation, so a "days left" column has to count from the time the container was created. Record when an `id` first shows up in a response and compute the remaining days from that.